A QA lead is comparing two runs of a research agent on Claude Managed Agents on Amazon Bedrock that produced different reports. He has been asking teammates which prompt and which revision of the agent each run used.

Each session thread, an execution thread within a session, carries that record. In the beta API on Amazon Bedrock, the thread's `agent` is a `BetaManagedAgentsBedrockSessionThreadAgent` with `type: "agent"`, a snapshot from thread creation time. It contains:

- `id` and the human-readable `name`
- `description` and the `system` prompt, each null if unset
- `model`, the model the agent uses
- `mcp_servers`, the MCP servers it connects to
- `tools`, its tool configurations
- `skills`, folders of skills with `{session_id}` filled in
- `version`, the agent version the snapshot came from

He compares `version`, `system` and `model` across the two threads.